Anthropic's case study on Figma listed four key results with Claude. First, designers, developers and product managers create working prototypes or apps in minutes without writing code. Second, teams explore more design and product ideas by automating time-consuming tasks. Third, non-designers can visualize ideas, which brings more people into the design process. Fourth, Claude Sonnet, named there without a version number, consistently delivered on code quality, design intent and speed.